A freelance developer is hired to let hotel chains pay for the Claude usage in a guest-messaging product. The client invites him to its Claude organization without the Admin role and expects him to do the whole setup.

Two conditions need checking before work starts on Linked billing, the Claude API beta that bills customers through their own Claude organizations. First, every step of setting up the app in the Claude Console requires the Admin role in the Claude organization, so either he receives that role or an admin performs the steps.

Second, the client's organization must pay Anthropic directly for API usage, using prepaid credits or invoiced billing. If it is billed through a cloud marketplace, it can't bill the hotel chains with Linked billing.